**Q: My MCP tool just passes the backend API's whole response to Claude. More data can't hurt, right?**

It has a cost. Everything an MCP tool returns goes into Claude's context, so fields Claude doesn't need only take up space. Trim the response to what the task uses.

In a fictional room booking server, the API's `GET /rooms` endpoint returns each room's floor and cost center along with its other details. The `find_available_rooms` tool leaves those two fields out. When Claude asks for a room for six people at 10 a.m., the result is:

```json
{"available_rooms": [{"id": 3, "name": "Room 215", "seats": 12}]}
```

The result keeps the room's id, name and seat count, and the id is what the `book_room` tool takes as its `room_id` input.